**I assumed that if a speed change looks likely to hurt answer quality on my Claude workload, my quality bar means I shouldn't bother testing it. Right?**

That reads the bar the wrong way. In a measured latency search, where many changes are compared on an eval, the quality bar determines which changes are kept. It never determines which ones are tested, so expecting a change to miss the bar is no ground for leaving it unmeasured.

Write the bar down before the first comparison, with its number (the one you chose, or the default) and a test for clearing it. An example test: the lower end of the interval over tasks is at or above the bar.